Meera builds an assistant for a video studio. One of its tools renders a preview clip, which can take many minutes, and the model often finishes everything else while the render is still going. She wants the model to have a clear way to say that it is idle until the clip is done.

The Claude beta Messages API defines a tool for this case, `BetaWaitTool20261101`, the wait tool. It is one of the types in `BetaToolUnion`, the union of tool definitions, alongside entries such as the bash, web search and code execution tools. The model calls it when it has nothing to do until a running tool call has a result. When Meera's code sees a `wait` call, it knows that the model's next step depends on the unfinished render.